The Messages API is Anthropic's interface for prompting Claude models directly, suited to custom agent loops and fine-grained control. Its model support is complete: on each platform that offers the API, the status is "Available" for all Claude models. No model is left out, so `claude-opus-5-6`, `claude-sonnet-5-6` and `claude-haiku-5-5` can all be called through it.